**I've run MCP servers for a while, and now I want one connected to Claude Managed Agents over raw HTTP. What's the overall flow, and which call carries what?**

The integration is split across two requests, both sent with the beta header `anthropic-beta: managed-agents-2026-04-01`.

The first is agent creation, `POST /v1/agents`. Here the agent declares the MCP server in its `mcp_servers` array, giving the server's name and URL, with no authentication.

The second is session creation, `POST /v1/sessions`. The session attaches a vault, which contains the credentials for that MCP server URL, by naming it in `vault_ids`, as in `"vault_ids": ["vlt_abc123"]`.

Create the agent first, because a session needs an agent that already exists.